A team whose computer-operating agent runs on a tight budget can send screenshots at 720p or 1366×768, both of which cost less and still perform strongly. A team with no special cost pressure has a reasonable starting point in 1080p, the size at which internal testing found performance and cost well balanced. These figures apply to computer use with Claude Opus 4.8 on Claude Platform, and each team should run its own tests to find the settings that suit its tasks best.